Suppose a lead agent in Claude Managed Agents should pass test writing to one helper agent and documentation to another. Those helpers are listed in `predefined_agents`, inside `subagents: {type: "enabled", predefined_agents: [...]}`. The same place holds `workflows: {type: "enabled"}` for dynamic workflows; these are active unless you disable them, and runs call for an added system-prompt line. Both settings belong to the `multiagent` field, an object of type `multiagent_20261001` that can be given to `agents.create()` or left out entirely.